The agent, the environment and the session all exist, yet the developer of a recipe-scaling tool for bakeries sees no activity and wonders what sets the work in motion. In Claude Managed Agents (beta), the trigger is a user event, a message from the application to the agent. When one is sent, the platform provisions a sandbox, and the environment configuration determines how that sandbox is built. The platform then runs the agent loop, in which Claude reads the message and determines which tools to use. The developer writes no code to build the sandbox or to pick tools for each request. With the Python SDK, open the event stream first and then send the message:

```python
with client.beta.sessions.events.stream(session.id) as stream:
    client.beta.sessions.events.send(
        session.id,
        events=[
            {
                "type": "user.message",
                "content": [
                    {"type": "text", "text": "Write a script that scales a 12-roll recipe to 300 rolls"},
                ],
            },
        ],
    )
```